**Fetched content in the prefix check**

Files sent by URL are handled differently from other request content in the prefix check, which models with preserved thinking, such as Claude Haiku 5.5, use to confirm that what precedes a thinking block is unchanged. The check normally compares what the request contains. For a URL file, the API compares the content it fetched instead. On the Claude API, an MCP tool list gets the same treatment: the comparison uses the list that the API fetched.